Dmitri handles finance reporting at a startup and wants to know how much Claude work each product team generates. An engineer has been estimating it by counting characters in prompts.

Responses from the Claude Messages API (`POST /v1/messages`) report this in a `usage` object, which the engineer can store for each call. In the beta API reference's example it contains:

- Token counts: `input_tokens`, `output_tokens` and `output_tokens_details.thinking_tokens`
- Prompt cache counts: `cache_creation_input_tokens`, `cache_read_input_tokens`, and `cache_creation` with `ephemeral_1h_input_tokens` and `ephemeral_5m_input_tokens`
- `server_tool_use`, with `web_fetch_requests` and `web_search_requests`
- `iterations`, `fallback_credit`, `inference_geo` (`"global"` in the example), `service_tier` and `speed` (both `"standard"`)

One figure may surprise Dmitri. `max_tokens` applies to each call to the requested model, and a request that uses server tools can call the model more than once, so `usage.output_tokens` can exceed `max_tokens`.